`render(users)` is the helper at the center of the character-limit example in the mcp-builder skill's Node/TypeScript MCP Server Implementation Guide (SDK v2). It builds the page and its text in the requested format. The example calls it once, then repeatedly halves the list and calls it again while more than one user remains and the text is longer than `CHARACTER_LIMIT`, the cap on response length.

```typescript
let users = data.users;
let result = render(users);
while (users.length > 1 && result.text.length > CHARACTER_LIMIT) {
  users = users.slice(0, Math.ceil(users.length / 2));
  result = render(users);
}
```